PowerPoint and Excel are the primary formats for real-world financial analysis and reporting, so the finance AI platform Rogo centered its most recent benchmarks on generating artifacts in those two formats. In those tests, said Head of Product Strib Walker in an Anthropic customer Q&A, Claude showed strong improvements in PowerPoint generation. Of the two things that attracted Rogo to Claude, he singled out artifact creation as the one that most directly tipped the decision. Rogo had Claude Opus 4.7 and Claude Sonnet 4.6 integrated at the time.